Priya, a graduate student, has been taking screenshots of her Claude usage overview every month so that she can compare spring with autumn. One month she forgot the screenshot.

The overview is Claude's monthly recap (Reflect), available on Free, Pro, Max and Ultra plans with memory on, and she has another route to the older ones: recaps of earlier months can be found in her data export. She can export her data on the web or Claude Desktop.

The export includes saved recaps, even those that the Reflect page doesn't show. Recaps she deleted are not included. Neither is a recap that the app hides because a chat, session or task it used was deleted, or because a newer recap for the same months replaced it. In some cases, a recap of a deleted chat, session or task stays stored longer and may appear until it's removed.